A journal referee trying the tool on an open problem wants to know how much checking happens late in a run, when most effort goes into new attempts. In the escalated rounds of `/math-proof:siege`, a skill of the math-proof plugin, verify queries are limited. Escalation starts at round ESC_ROUND and lasts while no complete proof or refutation of the goal is in hand. Allowed are the audit rule's goal audits, including those certifying a goal that was proved and then raised, and one chain check of a PROVED step. The final two rounds are the exception: there up to two queries may verify, or write up in full, the standing results the final document will present. The judge recognizes those rounds by the brief's opening 'Step: plan round …' line, which then says "one further round" or "the final round". A line carrying neither phrase marks an ordinary round.